**Q: Why would a code review company like CodeRabbit care about bundling the Claude API skill?**

CodeRabbit tied its reasoning to what it sees during review. The company said it reviews millions of PRs (pull requests) a week and notices how often stale API knowledge causes production issues. In its view, the Claude API skill keeps Claude current as SDKs change, so developers who build agents "run into fewer review-time surprises." These are CodeRabbit's own statements, given when Anthropic announced that CodeRabbit, JetBrains, Resolve AI, and Warp were bundling the skill.